The import script at a craft brewery's head office throws `KeyError: 'previous_status'` on one event and `KeyError: 'review_date'` on another. Both are `org_security_control_attestation_updated` activities from the Activity Feed of Claude's Compliance API, describing attestations (recorded values for security controls) on the Security posture page.

Both fields are legitimately optional. `previous_status` holds the attestation's value before the change, one of `completed`, `accepted_risk`, or `control_failed`. It is absent when `action` is `attested`, the action for a control that had no attestation. `review_date` is the UTC day, as an ISO 8601 date, on which the attestation is due to end. It is absent if the attestation was saved with no end date or was cleared.

```python
from datetime import date

before = activity.get("previous_status")
raw = activity.get("review_date")
ends_on = date.fromisoformat(raw) if raw else None
```

This Python fix treats a missing key and `null` alike.